Before submitting his meeting-agenda app, a solo founder named Arjun considers ticking every Zoom permission available in case he wants the features later. Today the app only reads meeting data.

The partner-built Zoom plugin for Claude, in Anthropic's knowledge-work-plugins repository, advises against that in its authentication-flows guide. Zoom OAuth permissions are called scopes, and the stated best practice is: "Request only the scopes you need. Fewer scopes = less user friction and faster app approval." The guide's two reasons concern the people who use the app and the speed at which the app is approved.

For Arjun, reading meeting data corresponds to `meeting:read`. Scopes such as `recording:write` (manage recordings), `webinar:write` (manage webinars) and `user:write:admin` (manage all users) serve nothing his app does, so he leaves them out.